`cost_down_proposals` is where the rfq-to-quote skill of the Claude for Manufacturing plugin records a cheaper way to make a part when its internal estimating model suggests one. The entry sits on the internal sheet, the document headed `=== INTERNAL COST SHEET — NOT FOR CUSTOMER ===`, and the suggestion never goes to the customer.